**Where to find the tax ID field in an existing Claude account**

Subscribers hunting through Claude's settings for a place to put their Tax or VAT ID should look alongside the payment method. On a paid account that has finished signup, the route runs through Settings > Billing, where an "Update" button sits next to the payment method on file. Clicking it opens a form in which the Tax or VAT ID field should be visible: the payment update form.